**`P0` (MCP SDK priority label)**

`P0` is the critical priority label in Model Context Protocol (MCP) SDK repositories. It applies to core functionality failures and to high-severity security issues, and like all priority labels it is used only on actionable issues. In the SDK tier requirements, a "critical bug" means a `P0` issue: Tier 1 SDKs must resolve one within 7 days, Tier 2 SDKs within two weeks, and Tier 3 SDKs have no requirement.